**Q: Full tool list for the Pinegap plugin for Claude?**

Pinegap, the AI-powered equity research platform, lists 18 tools on its Claude marketplace page. In the order shown, they are:

1. company-profile
2. competitive-landscape
3. earnings-price-reactions
4. executive-bios
5. health
6. latest-period
7. management-compensation-drivers
8. market-quote
9. podcast
10. primer
11. proxy-review
12. proxy-voting
13. red-flag-governance
14. stock-lookup
15. value-chain
16. watchlist-create
17. watchlist-list
18. watchlist-update

The names appear alphabetically, beginning with company-profile and ending with the three watchlist tools.